**Code review: raising a session's budget in Python**

The pull request handles a Claude Managed Agents (beta) session that paused at `budget_reached` after hitting its session budget, the hard cap on spend at public list rates. It uses the Python SDK:

```python
client.beta.sessions.update(session.id, budget=None)
client.beta.sessions.update(
    session.id,
    budget={
        "type": "limit",
        "max_list_cost": {"amount": "5.00", "currency": "USD"},
    },
)
```

**Comment 1: the first call makes the second impossible.** Removing a session's budget is permanent, and re-adding one afterward returns a 400 error. The clear-then-set pattern is valid for deployments: a deployment's budget can be cleared with `budget=None` in Python (`"budget": null` in JSON, `budget: null` in TypeScript, `budget: nil` in Ruby, `.budget(Optional.empty())` in Java, `Budget = null` in C#, `--budget null` in the CLI) and set again. For a session, change the cap directly.

**Comment 2: the amount is invalid.** `amount` takes whole cents, so `"5.00"` gets a 400. Five dollars is `"500"`. Zero, negative amounts and any `currency` besides `USD` are rejected in the same way.

**Comment 3: check the consumed cost.** The update also fails with a 400 when the new cap is equal to or below the session's consumed list cost. Confirm that the value sits at least a cent above `usage.list_cost`.

The corrected version is one call:

```python
updated_session = client.beta.sessions.update(
    session.id,
    budget={
        "type": "limit",
        "max_list_cost": {"amount": "500", "currency": "USD"},
    },
)
```

This works only for a session that was created with a budget; one created without a cap cannot be given one.